**The self-hosted Agent Proxy went down for a while and is back now, but sessions are still sitting in the queue. Won't they clear on their own?**

They may not. On a small fixed fleet of runners, sessions can stay queued once every runner has failed them, which can follow an outage of the self-hosted Agent Proxy. The remedy is to replace a runner, and the order matters. Bring the proxy back or fix the certificates first, and replace a runner only after that. A runner with the proxy's address fails a session when it can't connect and complete a TLS handshake within 5 seconds, so the proxy needs to be reachable first. If yours is healthy again, replacing a runner is the remaining step.